Each kind of item in a Claude API response needs its own display function in a stargazing-guide app, and those Go functions should receive a specific type instead of one catch-all struct.

The catch-all is a response union: the Anthropic Go SDK flattens every variant's fields into a single struct. To convert it, call the `.AsFooVariant()` method for the variant you want, where `FooVariant` is a placeholder name, or use `.AsAny()` when the union offers it. A type switch then routes each case. This example uses an illustrative union of `Dog` and `Cat`, with a default branch for unexpected types:

```go
switch variant := animal.AsAny().(type) {
case Dog:
case Cat:
default:
	panic("unexpected type")
}
```

Content blocks in a message from `client.Messages.New()` convert the same way:

```go
for _, block := range message.Content {
	if textBlock, ok := block.AsAny().(anthropic.TextBlock); ok {
		fmt.Println(textBlock.Text)
	}
}
```